Hook output in Claude Code received a size threshold in version 2.1.89, released April 1, 2026. Output over 10,000 characters was no longer injected directly into context. It was saved to disk, and what was provided in its place was the file path together with a 2,000-character preview.